# Self-check quiz: Claude API user profiles

A Claude Platform user profile stands for one end customer. Its `enforcement_actions` field lists open enforcement actions (restrictions or bans from Anthropic), and `enforcement_status` sums them up. Questions 1 and 2 use this entry, the profile's only open action:

```json
{
  "type": "restriction",
  "id": "enac_011CZkZEq4TnWb7xLfRgPm2v",
  "reason": "fraud_or_abuse",
  "action": null,
  "opened_at": "2026-10-02T19:30:00Z",
  "expires_at": null
}
```

**1. When did this action begin, when will it lapse, and what can the customer do?**
Anthropic opened it at the `opened_at` time, 19:30 UTC on October 2, 2026. A `null` in `expires_at` means no end date is set for it to end by itself. The `action` field describes what the end customer can do to clear it, and it is `null` in every case.

**2. Which `enforcement_status` does the profile show?**
`restricted`, since one or more actions are open and no ban is among them. Anthropic limits its service to this customer until the restriction ends, though some requests might still succeed.

**3. Suppose `expires_at` held a date. Must you cut the customer off?**
No. A restriction with an end date doesn't require you to stop serving the customer, and it might apply to only some models.

**4. A list call returns zero profiles and a non-null `next_page`. Are you finished?**
No. Empty pages and pages below `limit` can occur mid-list. Continue until `next_page` is `null`.

**5. An update sends only `name`. What happens to `metadata`?**
Nothing. `POST /v1/user_profiles/{id}` alters just the fields in the request. `name` and `access_type` replace, each `external_user_details` field sent replaces, and `metadata` merges per key.